For a view of the last 7 days of new leads and contacts in a CRM (customer relationship management system), including source, owner and stage, Claude users can turn to the Windsor.ai for CRM plugin from the Claude marketplace. The same view picks out the leads still waiting for a follow-up. The slash command that produces it is `/new-leads`.